**The closing report is not free**

An agent's last act in a security audit is to write up its findings, and those tokens come out of the same allowance as the earlier work. In Anthropic's three-request illustration, the write-up runs 6,000 tokens and follows 1,200 tokens of grep output, so the final request removes 7,200 tokens. The countdown goes from about 88,200 to about 81,000, and the response ends with `stop_reason: "end_turn"`. The allowance is `task_budget`, an advisory Claude API feature in beta behind the `task-budgets-2026-03-13` header.